**Q: I set `teammateDefaultModel` a while back to pick the model for my agent team teammates. Is that still how it's done, or did it become `teammateMode`?**

Neither. `teammateDefaultModel` was a global config key, one of the keys Claude Code keeps in `~/.claude.json`, and it was removed in Claude Code v2.1.234.

`teammateMode` has a similar name but a different purpose: it chooses how agent team teammates display, so it is about presentation and not model selection. It is also a regular settings key that can go in any settings file: user (`~/.claude/settings.json`), project (`.claude/settings.json`), local (`.claude/settings.local.json`) or the managed settings an organization deploys.